Rephrasing the goal is not a valid reason for the judge in `/math-proof:siege` (math-proof plugin) to append a second ledger line for it. Just two situations justify repeating the same claim under the goal tag. One is a change of status: an OPEN goal becomes PROVED or REFUTED, or a checking query exposes a gap, which sends the goal back to OPEN and requires retracting the PROVED entry. The other is a return to a goal held earlier in the run. The restriction exists because only the most recent [GOAL] line in force is treated as the goal.